`invalid_grant` differs from a timeout when a Linked billing (beta, Claude Platform) code exchange fails. The error says that the redirect URI was wrong, the PKCE code verifier was wrong, the code had expired, or the code had been used before. A bad redirect URI or verifier consumes the code, which sends the customer back to approve again. A timeout calls for a different response: post the same code one more time.